**One cause of a non-success result when starting a Zoom Layers mode**

A non-success result from starting a rendering context in a Zoom app can come from a package that still has to be downloaded. The Zoom plugin in anthropics/knowledge-work-plugins documents this in its reference for the Zoom Apps SDK's Layers API, naming the package as `aomhost`. If that download is needed, the method that reports non-success is `runRenderingContext`, called on `zoomSdk` as shown here.

```javascript
await zoomSdk.runRenderingContext({ view: 'immersive', defaultCutout: 'person' });
```